**The Claude Console login email arrived, but the link or code fails**

A login link or verification code that doesn't get you into your Claude Console account calls for two actions. Record the error message on your screen, and find out whether a known disruption or maintenance activity is under way. During an ongoing system-wide incident, holding off on more troubleshooting until service returns is the best course. The place to check for such incidents is the Claude status page.